**I only want to make a small change to my agent, but the update won't go through. It has an old custom tool named `ant__notify`. Related?**

Yes. Claude Managed Agents (beta) doesn't allow new custom tool names that start with `ant__`, although an existing tool might have one. An agent with such a tool accepts an update only if that update sends `tools` (`Tools` in C# and Go) without the `ant__` name. An update that omits `tools`, or resends it with `ant__notify` still inside, doesn't meet the condition.

Rename or remove the tool in your next update, alongside your other change. A replacement name can't start with `mcp__` or match a built-in tool such as `bash`. While the tool stays on a session's agent (after any overrides), new sessions are refused with a 400 error.